RPM, the requests per minute limit of the Claude Messages API, takes two sets of values across the Opus, Sonnet, and Haiku rate limit rows:

| Rows | Start tier | Build tier | Scale tier |
| --- | --- | --- | --- |
| Claude Opus 5.6/5.5, Sonnet 5.6/5.5, Haiku 5.5 | 4,000 | 10,000 | 13,000 |
| Claude Opus 5, Opus 4.x, Sonnet 5, Sonnet 4.6, Haiku 4.5 | 1,000 | 5,000 | 10,000 |

Each row has its own limit. Opus 4.x covers Claude Opus 4.8, 4.7, 4.6, and 4.5.